**Avoiding overwriting a custom session title in Claude Code**

A `SessionStart` hook that names sessions through its `sessionTitle` output risks replacing a name chosen earlier, for instance with `--name`, `/rename`, a hook's `sessionTitle` output, or `renameSession()` in the Agent SDK. Claude Code gives the hook a way to check first: any custom title arrives in the input as `session_title`. Titles that were generated for a session you never named are not custom titles, so they are absent from `session_title`.